The `repo` parameter of a Claude Code deep link (`claude-cli://open`) opens the clone or worktree of the named repository where the user most recently ran `claude`. It can do this because every run of `claude` in a Git repository records that directory's path against the repository's GitHub `owner/name` slug. Clones and worktrees are tracked separately. The welcome header shows which path was picked, so the user can confirm that the right clone opened.